A restaurant group's HR coordinator has a new sous chef role to create, a résumé from a walk-in applicant, and interview feedback to record. She needs to know whether Claude can put things into Breezy Hire or only read from it.

The Breezy HR MCP plugin, which connects Claude directly to a Breezy Hire instance, lists five tools for adding records:

- `add_candidate`
- `add_candidate_by_resume`
- `add_candidate_document`
- `add_candidate_scorecard`
- `add_position`

Four of the five concern candidates, and one, `add_position`, concerns positions. Going by the names, the new role matches `add_position`, the walk-in applicant matches `add_candidate_by_resume`, and the feedback matches `add_candidate_scorecard`. The remaining two are `add_candidate` and `add_candidate_document`. Because the Breezy HR MCP integration works through natural language, she describes what she wants added in ordinary sentences.